`stream: true` is rejected by `client.messages.create` in the Anthropic Ruby SDK: the call raises `ArgumentError` and nothing is streamed. For the Claude API, Ruby has a dedicated streaming method, `client.messages.stream`. A request that depends on beta features goes through `client.beta.messages.stream(..., betas: [...])` instead.

```ruby
# Raises ArgumentError:
# client.messages.create(..., stream: true)

# Streams:
stream = client.messages.stream(
  model: :"claude-opus-5-6",
  max_tokens: 64000,
  messages: [{ role: "user", content: "Describe a tide pool" }]
)
stream.text.each { |text| print(text) }
```